Two developers share a Ruby repository for a recipe-planning app. One of them pasted her API key into the line that creates the Claude client, and now her colleague edits that line every time he runs the code on his laptop.

The Anthropic Ruby SDK can find credentials without any argument. Called bare, `Anthropic::Client.new` resolves them from the environment: the `ANTHROPIC_API_KEY` variable, the `ANTHROPIC_AUTH_TOKEN` variable, or a profile created by signing in with the `ant auth login` command.

```ruby
require "anthropic"

client = Anthropic::Client.new
```

This is the preferred form for local development, and it keeps the key out of the source file, so each developer supplies their own credentials. The explicit form, `Anthropic::Client.new(api_key: "your-api-key")`, is meant only for cases where a specific key must be injected.